**Which Claude Enterprise visibility settings are reversible**

The Compliance API (the record of conversation content and audit log events) and OpenTelemetry export (operational telemetry sent to an observability stack) are toggles and destinations in Claude Enterprise that an organization can change at any time. Retention, the period for which conversation content is kept, is different in kind. The setting itself moves freely, but the content it deletes doesn't come back, which makes it the visibility decision that is hard to walk back.